# Which measurement to use with extended thinking on the Claude API

Requests to Claude Sonnet 5.5 with extended thinking involve several numbers that are easy to confuse. Extended thinking places reasoning in `thinking` blocks and the answer in `text` blocks of `response.content`. Choose by the question you have; the code uses the Anthropic Python SDK.

**How large is my prompt, before I send it?** Use token counting:

```python
base_token_count = client.messages.count_tokens(
    model="claude-sonnet-5-5", messages=messages
).input_tokens
```

**Will the request fit?** Add that count to `max_tokens`. The sum has to fit within the model's context window. In a Claude Cookbook example, a 102-token prompt with `max_tokens` of 16000 came to 16102.

```python
total = base_token_count + max_tokens
```

**What did the request actually use?** After the call, read `response.usage.input_tokens` and `response.usage.output_tokens`.

**How long is the reasoning text I can display?** With `thinking={"type": "adaptive", "display": "summarized"}`, add up the lengths of the thinking blocks. The result is in characters rather than tokens, and it describes the summary only.

```python
summary_chars = sum(
    len(block.thinking) for block in response.content if block.type == "thinking"
)
```

On Claude Sonnet 5.5 this can be zero, since adaptive thinking may skip reasoning altogether and the default `display` of `"omitted"` returns empty thinking text.

**About how many tokens went to thinking?** Multiply the word count of each text block by 1.3, sum the results, and take that away from the output tokens:

```python
final_answer_tokens = sum(
    len(block.text.split()) * 1.3
    for block in response.content
    if block.type == "text"
)
thinking_estimate = response.usage.output_tokens - int(final_answer_tokens)
```

Splitting on whitespace counts words, not tokens, so this last figure is a rough estimate and not an exact breakdown.